A designer is experimenting with a caption generator, a single web page written in TypeScript. When the page sends its call straight to Claude, the request isn't accepted.

Any request that goes directly from a browser to the Claude API is a cross-origin (CORS) request. The API accepts it only if it carries this header:

```
anthropic-dangerous-direct-browser-access: true
```

With the Claude TypeScript SDK, she doesn't write the header by hand. Setting `dangerouslyAllowBrowser` to `true` makes the SDK send it.

Two limits remain. Anyone who uses the page can read the credential in its code, so she should check the TypeScript SDK guide's Runtime support entry for the cases where that exposure is acceptable. Also, some organization and workspace settings block browser requests even with the header. The usual design for a web app routes calls through a back end that holds the credential.